Reversia cut the time to launch a new language on a merchant's Shopify store from two to three weeks to minutes after building on Claude, according to Anthropic's case study. The merchant activates a language, and the entire store is translated automatically: products, collections, metafields (structured store data), URLs, SEO metadata and internal linking. No manual verification of links or content completeness is required. Claude Sonnet 4.6 was the primary translation model at the time of the study.